**What goes away when an old identity provider is retired in Claude**

People whose membership came solely from one SCIM directory lose it the next time a remaining directory syncs, if that directory's identity provider has been deleted. The same deletion drops the identity provider's group-to-role mappings and domain routing, and its directory is disconnected. A parent organization with just one identity provider has a different option: it can switch off that provider's SSO or directory sync, since deletion isn't allowed. This describes identity provider deletion in Claude's multiple identity providers beta for centralized management, on Enterprise plans and Claude Platform.